Updating Claude's settings in a Slack channel requires an ID beginning with `slch_`, which differs from Slack's own channel ID such as `C05HJKL6MNP`. To get from one to the other, pass Slack's workspace and channel IDs as filters when listing channels, and keep the `id` that comes back. In Python, the Claude Tag API (beta, Claude Enterprise only) method for this is `slack_channels.list`:

```python
client = anthropic.Anthropic()

results = client.beta.organization.claude_tag.slack_channels.list(
    slack_workspace_id="T01ABCD2EFG",
    slack_channel_id="C05HJKL6MNP",
)

ids = [channel.id for channel in results.data]
```